Everything in a fitness-coaching app works except the part where the coach agent's long-term notes about each member are saved. Those calls come back with a 400. The app routes its traffic through an outbound proxy that stamps `anthropic-beta: managed-agents-2026-04-01` on each request.

The proxy rule is the cause. In Claude Managed Agents (beta), the notes live in a memory store, reached through `client.beta.memory_stores.*`. These endpoints have their own beta header, which the SDK already sets. The proxy then adds the general one, and a memory store request carrying both headers returns a 400.

A memory store request should carry this value in place of `managed-agents-2026-04-01`:

```
anthropic-beta: agent-memory-2026-07-22
```

Deleting the proxy rule fixes it for SDK traffic, because the SDK also adds `managed-agents-2026-04-01` for agents, environments, sessions, vaults, deployments and deployment runs. Raw HTTP code must choose the header per endpoint.